Managing Zoom Phone hardware in sub accounts draws on APIs such as Add a device, List devices, Sync deskphones and List Smartphones. Firmware is handled through List updatable firmwares and the firmware update rule APIs, while other calls work with provision templates and with line key position and settings information. The partner-built Zoom plugin in Anthropic's knowledge-work-plugins repository lists these device APIs under Zoom's classic OAuth scope `phone:master`.